A chat worker written in Python can cache its system prompt during boot, before taking any requests. It needs the model ID (`claude-opus-5-6` for Claude Opus 5.6), a `cache_control` marker on the system text, a placeholder user message, and `thinking` and `effort` settings copied from its production calls. Adaptive thinking and high effort below merely stand in for those.

```python
client.messages.create(
    model="claude-opus-5-6",
    max_tokens=0,
    thinking={"type": "adaptive"},      # match real traffic
    output_config={"effort": "high"},   # match real traffic
    system=[{"type": "text", "text": SYSTEM_PROMPT,
             "cache_control": {"type": "ephemeral"}}],
    messages=[{"role": "user", "content": "warmup"}],
)
```

Mismatched settings risk a cache entry that goes unused. On the Claude API this call is known as a cache pre-warm.